**A method-limited allow entry in Claude Tag**

An allow entry that names a host and lists `methods` is the Claude Tag way to let only some HTTP methods through to that host. The list draws on `GET`, `HEAD`, `POST`, `PUT`, `PATCH`, `DELETE` and `OPTIONS`.

```json
{"match": {"hosts": ["crm.example.com"], "methods": ["GET", "HEAD"]}, "action": {"type": "allow"}}
```

The limit has an exception: a request using another method still goes through if a credential or a different allow entry matches it. Such entries belong to a Bundle and are set with the Claude Tag API, a beta for Claude Enterprise organizations only.